A mentor teacher reads a student teacher's rounding lesson. The notes warn about midpoint numbers, but the only midpoint question is a starred bonus at the bottom of the worksheet. Is the case covered?

By the coverage rules in the math reference of Anthropic's `k12-lesson-plan-creation` skill, it is not. A structural case, meaning one distinct form of problem under a standard, does not count as covered if it appears only in prose: the SWBAT learning goal, an anticipated challenge, a teacher move or the Discuss notes. If the prose names a case, a numbered problem must present it to students.

A required case may also never be relegated to an optional extension or bonus, because most students would never meet it. Overcorrecting fails too: a set of all-hard problems that drops the baseline case fails coverage exactly as an all-easy set does.